**Where dynamic workflows execute**

Dynamic workflows run agents' scripts inside the server itself on self-hosted Claude Managed Agents. The feature is in beta, and its default state is on. That sets it apart from features such as MCP servers, Git repositories and web tools, which are off after installation until you configure a server setting. Because it's active without any setup step, the operator has to decide whether to keep dynamic workflows on.